`max_tokens` serves a second purpose in the Anthropic TypeScript SDK. Besides being a parameter of a Messages request, it feeds a client-side estimate of how long a non-streaming request could run. When the value is greater than 21,333, the estimate comes out above 10 minutes. The SDK responds by throwing an `AnthropicError`, and the request never goes to the Claude API. Setting any `timeout` value on the client or the request disables this check.